A grant-proposal drafting tool has always sent a request and waited for the whole reply to arrive at once, with `max_tokens` set to 8,000. Its developer is moving the Messages API code, which ran without thinking, to Claude Sonnet 5.6. Thinking uses output tokens on that model, so for document work at `low` effort (the level that minimizes thinking) he adds about 16,000. The new limit is 24,000.

That number crosses a threshold. If the new `max_tokens` limit is greater than 21,333, the SDK requires the response to be streamed, meaning received in pieces as it is generated. His drafting call to `claude-sonnet-5-6` must therefore switch to streaming. A second call in the tool, which goes from 4,096 to 20,000, stays under 21,333 and doesn't trigger the requirement.